The Claude Cookbooks `model-check` command tells Claude how to respond to a superseded model, meaning one that is still served but has a newer model in its family. The default is to recommend updating to the latest model in that family. There is one exception. If the file pins the model for a documented reason, with pricing tables, recorded eval or benchmark results, and model-specific billing behaviour named as such reasons, Claude notes the pin and moves on.